**Q: I came across "Invoices & Payments for GoHighLevel" while browsing Claude plugins. What is it for?**

Invoices & Payments for GoHighLevel is a MakeBox plugin listed in the Claude plugin marketplace, and it handles billing work in GoHighLevel. With it you can see who owes you money in GoHighLevel and for how long. You can send invoices and payment reminders, which you approve before they go out. It also lets you set up recurring invoices, check what was paid, and record payments that arrived in cash or through a bank. In short, it covers billing a customer, following up on late invoices, and keeping track of the money received.